Two years of small internal tools have left Sofia with a handful of Claude Code plugins to look after. One of them chooses which agent a session uses, through a setting in the plugin. While using it she comes across this notice:

```
A plugin's `agent` setting is deprecated
```

The notice refers to the setting that her plugin uses. In Claude Code, the `agent` setting of a plugin is deprecated, and this message is how Claude Code flags it. A related message, `Plugin "<name>" set this session's agent`, concerns the same setting and gives the name of the plugin involved.

Sofia checks which of her plugins contain an `agent` setting and notes them as depending on a deprecated option. She also leaves the setting out of the new plugin that she is drafting.